A site reliability engineer at a streaming service has a report showing that one function eats most of the request time. She still has no idea what is wrong with it, and she hesitates to collect more data from live servers that are already struggling.

Both of her problems are limits that Anthropic's article "Optimize code performance quickly" (October 6, 2025) attributes to profiling, the practice of measuring where an application spends its time. The article says profiling reveals where time goes but not why a specific code path is inefficient. It also says that profiling in production requires careful sampling, so that the measurement doesn't hurt performance further. The result, as the article puts it, is data pointing to slow functions without a clear optimization path. It contrasts this with Claude.ai, where Claude explains why pasted code is slow and how to fix it.